This message in your logs comes from the Claude Messages API's preserved-thinking check:

```text
messages.7.content.0: Invalid `signature` in `thinking` block. The block is bound to a different conversation. Remove the block, or set `thinking.block_binding.prefix_mismatch_behavior` to "drop_block".
```

It is a 400. The leading path locates the thinking block whose recorded conversation (system prompt, tools and earlier messages) no longer matches what you sent, on a model with preserved thinking such as Claude Mythos 5.2. The text offers two ways forward: removing the block, or switching to `"drop_block"`. You get this response when `prefix_mismatch_behavior` is `"error"` (beta header `thinking-binding-controls-2026-08-01`).